Staging a change only records a proposal and leaves live data untouched, which is why the anthropics/commerce-agents merchant agent on Managed Agents can call its `stage_*` tools with no confirmation, as it can its read tools and `discard_change`. Confirmation is reserved for `save_memory` and `apply_change`, both marked `always_ask`. Any new tool on the MCP server stays unusable until someone enables it in the agent's manifest, a permission setup that the repository calls deny-by-default.